**What does `accepted_risk` mean on a Security posture activity, and is it worth an alert?**

*First week on the job, and this value just showed up in our logs.*

The status `accepted_risk` means that someone accepted the risk of not meeting a security control in Security posture. One of Anthropic's sample detection rules alerts on it so that a second person can review the decision. The rule runs in your security information and event management (SIEM) system over stored Compliance API Activity Feed activities:

```sql
type == "org_security_control_attestation_updated"
AND status == "accepted_risk"
AND actor.type != "system_actor"
```

The last line removes automatic changes, which keep the `status` without being an acceptance. The query is in no particular query language, so adapt it to your SIEM.